**How often should we look at AI pilot metrics? I'm thinking weekly tracking plus a monthly review.**

That matches what Anthropic's "Enterprise AI Transformation Guide for Life Sciences" recommends. Track the pilot's success metrics weekly to catch issues early, and review them monthly to spot trends. The guide adds a third instruction: adjust based on data rather than assumptions. It says this routine builds accountability and confidence in your AI program. The metrics in question typically span adoption, efficiency, quality, scientific and regulatory impact, and satisfaction, and they are set before the pilot launches.